`2026-10-21` is an API version that Claude models numbered 4.6 or lower do not support on Amazon Bedrock's `bedrock-runtime` endpoint. It matters because the latest version of the Anthropic SDK sends it by default, and routing through Bedrock does not change that default. A request that carries `2026-10-21` to one of those models can be answered with a 400 error.